**Worked example: a Windows laptop that ignores its Claude Desktop on 3P policy**

An administrator writes the configuration for Claude Desktop on third-party (3P) to `HKCU\SOFTWARE\Policies\Claude` on a user's Windows laptop. The user reports that the app shows the standard claude.ai sign-in screen.

**First check: timing.** The app was open when the policy arrived, and a configuration applied while the app is running is a known cause of this screen. The administrator has the user fully quit Claude Desktop and relaunch it. The sign-in screen returns.

**Second check: machine policy.** Claude Desktop ignores the `HKCU` configuration when machine policy is also present, so the administrator inspects the machine key:

```
reg query HKLM\SOFTWARE\Policies\Claude
```

The output lists one value of type `REG_EXPAND_SZ`, while the app reports its managed configuration as invalid or absent. The two observations are consistent. The app can't read a `REG_EXPAND_SZ` value, yet that value still counts as machine policy, and its presence causes the app to disregard what is under `HKCU`.

**If support is needed.** Suppose setup still fails after the administrator has dealt with the machine policy and relaunched the app. A diagnostic report comes before the support request. On the laptop itself, the administrator selects **Help → Troubleshooting → Generate Diagnostic Report**, clicks **Export to file**, and picks a location for the `.zip` file. Had Claude's window been empty, that menu item would have opened the save dialog right away. The administrator reviews the files in the `.zip` file and then sends it to the organization's Anthropic representative.